**Is there a ready-made Claude Managed Agents example for keeping up with a technical field?**

I'd like a weekly summary of what changed in my area without reading every blog myself. Does Anthropic offer a starting point, or do I build it from nothing?

**Answer:** Start with the Field monitor quickstart for Claude Managed Agents. It is an agent template that scans software blogs for a topic and writes a weekly what-changed brief. The template has two files. `agent.md` is the agent definition, which holds the model, the tools and the instructions. `deployment-weekly-field-digest.yaml` is a scheduled deployment, which points at that agent, supplies the opening message and sets when it runs. Read the first file to see what the agent does, and the second to see its weekly timing.